**A strict tool call's block never closed during streaming, and its input is cut off. What do I send Claude about it?**

Send nothing about that call. On the Claude API, a streamed strict tool call whose content block stays open is left out of your next request, and it does not get an `INVALID_JSON` error `tool_result`. That error pattern, which wraps unparseable input and sets `is_error` to `true`, is meant for other invalid or incomplete input from fine-grained tool streaming.

A strict tool's input can arrive in larger parts or all at once at the end of the call, even with `eager_input_streaming` on, and the block can remain open with its input cut short. Run the tool only when the stop reason is `tool_use`.